Before touching code, a developer at a textbook publisher wants to know what her service will have to judge from when an editor asks Claude something. She especially needs the conversation and the model in use.

With Inference hooks, offered only to Claude Enterprise organizations, Anthropic posts a prompt frame to her AI security server before inference starts. It is a JSON object with nine fields: `type`, `request_id`, `tenant_id`, `actor`, `source`, `messages`, `session_id`, `model`, and `metadata`.

The conversation is in `messages`, an array holding the transcript up to the current model call. The model is in `model`, the public identifier such as `"claude-sonnet-4-5"`, given when available. Since `model` is a string or null, her Python code should allow for the null case:

```python
transcript = frame["messages"]
model = frame["model"] or "unknown"
```